"Claude Code: Foundations", Anthropic's introductory webinar on its agentic coding tool Claude Code, follows a three-part arc over one hour. It starts at a cold install and ends that stage with a fixed bug. Next, it teaches Claude the rules of a codebase. Finally, it shows how teams scale a single agent into a fleet of agents.